Anneliese keeps her team's automation scripts in a shared folder beside her project checkout. One of them coordinates dozens of agents to review changed files. She points Claude at it from inside her project and wants it launched without copying the file over.

The script is a Claude Code dynamic workflow: JavaScript that a runtime executes to orchestrate many subagents. Claude is able to start a workflow only from a script file that the session already has permission to read, and her shared folder lies outside the working directory.

She grants access first, in one of two ways. She can add the folder that holds the script with the `/add-dir` command, or she can create a Read allow rule covering it. Once the session is allowed to read the file, she asks Claude to start the workflow from that path.